Ski patrollers at a small resort have to log in to their shift board again every morning. The developer added that step as a crude way to check that each person's Claude login to the app is still good.

Signing in with Claude, a Beta Service, offers a quieter check called a refresh. If the original sign-in included the `offline_access` scope, the app holds a refresh token. Whenever it needs a current ID token (the signed JWT that identifies the person), for example to check that the person's access hasn't ended, it sends a token request to `https://auth.claude.com/v1/oauth/token` with these values, alongside its client authentication:

| Parameter | Value |
| --- | --- |
| `grant_type` | `refresh_token` |
| `refresh_token` | The app's current refresh token |

An ID token comes back when the refresh's scopes include `openid`. The response also carries a new `refresh_token`, which the shift board must store in place of the old one.